**`lti_platform_created` and `lti_platform_updated` (Compliance API)**

`lti_platform_created` and `lti_platform_updated` are activity types listed by the Compliance API endpoint GET `/v1/compliance/activities`. The `LtiPlatformCreated` object records that Anthropic staff created an LTI platform integration on behalf of an organization. The `LtiPlatformUpdated` object records that Anthropic staff updated such an integration, again on the organization's behalf. Both types describe actions taken by Anthropic staff.